A Claude Code mod that submits prompts or spawns subagents uses up the turn allowance of the run that loads it, whether that allowance is `--max-turns` on `claude -p` or the Agent SDK's turn limit. Once the allowance is spent, the mod's calls come back refused with the reason `the run reached its --max-turns limit`. The fix is a higher limit at startup or, failing that, a mod that quits making the call. This refusal isn't necessarily final: if the user or the SDK application sends the run another prompt, counting starts over and calls go through.